**Q: There are so many breathing and mindfulness apps already. Why would Kostiantyn Vlasenko bother making yet another one?**

Timing was the gap he saw. Vlasenko, a project manager at Mythical Games, found that breathing techniques and mindfulness kept his stress under control, but he couldn't find a tool that kicked in during moments of actual stress. In Anthropic's May 1, 2026 profile he put it this way: "The existing apps could notify me to do some deep breathing at 10:00 PM or whatever. But they didn't understand that I'm stressed right now." The idea for Respiro crystallized while he was on vacation in the mountains of western Ukraine: an app that detects stress signals in real time and then offers a guided breathing exercise.